**When the database still holds thinking that was stripped**

A harness may remove thinking from kept turns at compaction time while its store retains the original blocks. Re-deriving the transcript later can then produce different bytes, and Claude models with preserved thinking (Claude Opus 5.5 and Claude Haiku 5.5, for example) compare each request's history with what their thinking signatures recorded. Such a harness has to record a marker so that it repeats the same strip. The goal in the Claude API integration is a deterministic strip, where all assistant turns before the compaction boundary are sent without thinking on every request and after any restart.